Anything that couldn't be confirmed, or that a subject matter expert might need to verify, has a dedicated place in the brief Claude writes after support research: Gaps & Unknowns. What to do afterward goes under Recommended Next Steps, which covers the action if the answer must go to a customer, the action if more research is required, and whom to consult if verification is needed. Both headings are part of the template in Anthropic's customer-research skill, within the customer-support plugin.